On Claude Platform, `POST /v1/user_profiles/{id}` edits a user profile by changing just the fields in the request. Two kinds of input make it return a `400`. One is `null` for a field in `external_user_details`, whose values can be replaced but not cleared. The other is the presence of `enforcement_status` or `enforcement_actions`, since Anthropic sets those. Including either enforcement field in a request that creates a user profile produces a `400` as well.